An IT administrator notices that developers' Claude Code terminals can send notes to each other and wants to know which switches govern that.

The feature is cross-session messaging (v2.1.224 or later on macOS, Linux and WSL 2; v2.1.234 or later on native Windows). Its related settings are `crossSessionInbound`, `isolatePeerMachines` and `dialogExpiry`. Claude uses two tools for it: `ListAgents` discovers sessions and `SendMessage` sends.

Setting `isolatePeerMachines` to `true` requires the user's approval before a message goes beyond the machine, even in `bypassPermissions` mode. Setting `crossSessionInbound` to `refuse` discards incoming messages. To remove both tools and refuse messages for an organization, she puts this in managed settings:

```json
{
  "permissions": {
    "deny": ["SendMessage", "ListAgents"]
  },
  "crossSessionInbound": "refuse"
}
```

Denying `SendMessage` also removes messaging to subagents and agent-team teammates, because the same tool serves both.